Every week the coordinator of a church pantry drives to the supermarket to fill gaps on her shelves, paying shelf prices, and she wonders whether there is a cheaper way to feed the same families. Anthropic's case study on Montgomery County Food Bank in Texas describes an agency in a similar position. The food bank's sourcing team had noticed that many partner agencies still bought supplemental food from grocery stores at retail margins. The team walked one agency through Claude in Excel to see what it bought, where, and at what price. It then compared those purchases with the at-cost rates the food bank gets from retail partners. That agency, the first to buy through the food bank, moved all of its food purchases there. The case study reported that it spent 40% less to serve the same neighbors.